**Q: My orchestrator agent's context fills up with old tool output it no longer needs. Is there a technique for clearing that without breaking the conversation?**

The technique is called context editing. Anthropic's "Building Effective AI Agents" guide recommends it as one of the context management strategies for hierarchical multi-agent systems, where the orchestrating agent's context can grow too complex to handle well. As the guide describes it, context editing automatically clears stale tool calls and their results when you approach token limits, and it does this while keeping the conversation flow intact. What gets removed is the outdated tool traffic, and the trigger is nearing the token limit.